**Stored values missing on the callback**

*Sign in with Claude, beta. I save `state`, `nonce`, and the PKCE code verifier against a `SameSite=Strict` cookie. When the browser returns from `auth.claude.com`, my handler can't find them. What's wrong?*

Look at the cookie attribute. The cookie that ties those three values to the browser must arrive on the redirect from `auth.claude.com`, and for that it needs `SameSite=Lax`.

You can fix this without changing your main session cookie. Set a separate cookie just for the sign-in, mark it `SameSite=Lax`, and use it to find the stored `state`, `nonce`, and Proof Key for Code Exchange (PKCE) verifier when the callback arrives. Your main session cookie can remain `Strict`.